A receiving inspector wants three things from whoever wins the contract for a new turned shaft: proof of where the metal came from, measurements of the first piece before the rest are made, and a signature vouching for each batch. She needs to tell purchasing what to ask for.

Three quality clauses, meaning requirements a supplier must meet before it may ship a part, match her wishes in the clause list of the supplier-quote-request skill in the Claude for Manufacturing plugin. Material certification obliges the supplier to supply mill certs traceable to the heat or lot. First article inspection obliges it to submit a full dimensional report on the first production part before running the balance. A certificate of conformance obliges it to ship with a signed statement of conformance per lot. The skill places such clauses in the quote request, since they are part of the price.